**Q: Quick check before I create storage for Enterprise Frontier Safeguards (EFS) on Amazon Bedrock. Our customer's cloud team is building the S3 bucket. Which Region do I give them, and whose account ID belongs in the policies?**

Give them the Region where you will create their Bedrock project. The account ID is yours: `aws:SourceAccount` must be set to your platform's AWS account ID in the bucket policy and again in the KMS key policy, not to the end customer's ID.

EFS keeps retained prompts and responses in customer-controlled storage, and a platform is a company that serves Claude to its own end customers through Bedrock. Either the platform or the end customer can hold the bucket and key. Whichever party holds them creates them by following AWS's bucket and key instructions, with these Region and policy settings.